A veterinary clinic's scheduling assistant has 120 tools, and its developer keeps a hand-written keyword table that guesses which ones to send with each message. The table misses often. The tool search tool in the Claude API replaces it: Claude searches the catalog itself and loads only what it needs. The tool has two variants, both available on Claude 4.5 and later models, and each is declared as an entry in the `tools` array.

The regex variant, where Claude builds patterns:

```json
{
  "type": "tool_search_tool_regex_20251119",
  "name": "tool_search_tool_regex"
}
```

The BM25 variant, where Claude writes natural language queries:

```json
{
  "type": "tool_search_tool_bm25_20251119",
  "name": "tool_search_tool_bm25"
}
```

The developer adds one of these entries, sends every clinic tool in the same array, and sets `defer_loading: true` on the tools that should wait until they are found. The search entry itself is never deferred.